**If a model isn't enabled in our cloud account, will a self-hosted Claude Managed Agents server warn me at startup?**

Don't count on the startup log for that. After you change the inference provider settings and restart, the log shows a line such as this one, here for Amazon Bedrock:

```text
level=INFO msg="upstream credential resolved" provider=bedrock
```

It tells you that the server found a credential for the provider it names. It doesn't prove that your account has any particular model enabled. A missing model appears later, as a `session.error` on the first turn that uses the model, so running a turn with a model is how you find out.